The `server_tool_use` object within `usage` holds a counter called `web_fetch_requests`. In a Claude Messages API response, its value is the number of web fetches, meaning retrievals by the web fetch tool, that the request made. The object appears next to `input_tokens` and `output_tokens`. In the excerpt below, one fetch took place.

```json
{
  "usage": {
    "input_tokens": 25039,
    "output_tokens": 931,
    "server_tool_use": {
      "web_fetch_requests": 1
    }
  }
}
```